Claude Haiku 4.5 is priced at $1 per million input tokens and $5 per million output tokens, written $1 / MTok and $5 / MTok, where MTok means one million tokens. These are base prices. Requests sent through the Batch API get a 50% discount, which applies to input and output alike.